**Security considerations for claude-tag-plugins scripts**

The scripts bundled in anthropics/claude-tag-plugins, the plugin repository for @claude (Claude Tag), use this header:

```
Authorization: Bearer ${TOKEN}
```

They rely on a runtime that injects credentials into outbound requests. Outside that runtime, for example in local development or in CI without secrets configured, the token variable is unset or holds a placeholder, and requests are rejected with `401`. The repository's README warns never to commit real credentials and says to configure them through the runtime's secret injection mechanism.